An analyst at a venture fund is drafting a memo on companies that sell AI agents. She wants one example in which a company reported business growth after settling on a particular language model, and she needs the figure and the model to be right.

Anthropic's customer case study of Lindy supplies one. Lindy, an AI-powered automation platform whose customers build AI agents to work alongside their teams, made Claude Sonnet 3.5 the default model for those agents. The default model is the one an agent uses unless the customer picks another. Since implementing Claude Sonnet 3.5 in that role, Lindy achieved 10x customer growth, the case study says. In her memo she should describe the figure as growth in customers, tie it to Claude Sonnet 3.5, and attribute it to Anthropic's case study.